`Validate` and `ResponseValidation` are the Anthropic C# SDK's tools for checking upfront that a Claude API response is completely well-typed. `Validate` is a method called on a response (`parameters` is a `MessageCreateParams` instance):

```csharp
var message = await client.Messages.Create(parameters);
message.Validate();
```

`ResponseValidation` is an option. It can be set on the client:

```csharp
AnthropicClient client = new() { ResponseValidation = true };
```

It can also be set for a single method call:

```csharp
var message = await client
    .WithOptions(options =>
        options with { ResponseValidation = true }
    )
    .Messages.Create(parameters);
```